At a board meeting of a small crossword publisher, a director objects to a slide about the new clue-writing assistant. The company pays for what it uses, he says, so why should there be any ceiling, and is it merely a suggestion?

The developer can answer both parts. The Claude API has spend limits, which cap the monthly cost of API usage, and rate limits, which cap requests per minute (RPM) and tokens per minute (TPM). They exist for two reasons: to prevent misuse and to manage capacity. They are not advisory either, because the API enforces both kinds.

For the clue assistant, this means designing within the limits of the organization's usage tier, the level that it is placed on automatically. The developer reads the values at `https://platform.claude.com/spending/rate-limits` and `https://platform.claude.com/spending/spend-limits`. If the puzzles need more room, the publisher can request higher limits.